The domain-wide delegation entry for a Claude Tag Google service-account connector, kept in the Google Admin console, must contain each scope that the connector requests. If one is missing, Google refuses the token request. Claude then reports HTTP 502, and the reason starts with this text, with the connector's name in place of the placeholder:

```text
injection failed ("<connection name>")
```

The requested scopes are the ones entered in **Scopes**, or `https://www.googleapis.com/auth/cloud-platform` if that field was left empty.